**Memo to the platform lead: can our stack run Claude search results?**

You asked whether the cited-answers proposal limits our choice of cloud or model. The proposal depends on search result content blocks (`"type": "search_result"`). We put our own documents in them, and Claude attributes its answer to those documents in the way it does for web search results, repeating the source and title we gave. The feature targets Retrieval-Augmented Generation (RAG), where answers rest on retrieved documents.

**Platforms.** The status is stable everywhere it is offered: Microsoft Foundry, Claude Models on Google Cloud in both the Google managed and Anthropic managed forms, Claude Platform on AWS, Amazon Bedrock, Amazon Bedrock (bedrock-runtime) and the Claude API. Search results are eligible for zero data retention (ZDR), although restrictions apply to Covered Models.

**Models.**

| Family | Supported model IDs |
| --- | --- |
| Fable | `claude-fable-5-2`, `claude-fable-5-1`, `claude-fable-5` |
| Mythos | `claude-mythos-5-2`, `claude-mythos-5-1`, `claude-mythos-5`, `claude-mythos-preview` |
| Opus | `claude-opus-5-6`, `claude-opus-5-5`, `claude-opus-5`, `claude-opus-4-8`, `claude-opus-4-7`, `claude-opus-4-6`, `claude-opus-4-5-20251101` |
| Sonnet | `claude-sonnet-5-6`, `claude-sonnet-5-5`, `claude-sonnet-5`, `claude-sonnet-4-6` |
| Haiku | `claude-haiku-5-5`, `claude-haiku-4-5-20251001` |

**One product constraint.** If we build on Managed Agents, a tool result is the only place where a `search_result` block is accepted, and each block should have `citations.enabled` set to `true`. Citations are absent from the `agent.message` events that Managed Agents produces, which matters for a design that shows sources beside each answer.